A trade-show organizer opens a Slack channel for each expo. Once an expo closes, the developer wants code to clear what Claude stored for that channel, while the sales team still needs to scroll back through the exhibitor chat.

The Remove Slack Channel endpoint of the Claude Tag API (beta, Claude Enterprise organizations only) covers both needs. Given the channel's `slch_` ID, it deletes the data that Claude Tag holds for the channel, including settings, sessions, and memory. This is the same removal that an organization owner makes in claude.ai.

Slack itself is untouched: the channel isn't deleted, archived, or changed, and neither are its messages. The removal can't be undone, some related data can remain, and the API usually refuses it while Claude is on in the channel, so the developer sets `enabled` to `false` first.